A model's "default effort" entry serves two purposes on Claude Platform. It gives the effort parameter's default on the Claude API, and its absence signals that the model does not support the parameter at all. Claude Fable 5.2 and the legacy Claude Sonnet 4.6 show `high`. Claude Opus 5.6, Claude Sonnet 5.6 and Claude Haiku 5.5 show `medium`. Effort is what steers adaptive thinking, where the model decides how much to think.